**Doing a model inventory before a cleanup sprint. Three of our config files still point to Claude 2.0, Claude 2.1 and Claude Sonnet 3. Can any of these stay?**

None of the three can stay. Anthropic retired Claude 2.0, Claude 2.1 and Claude Sonnet 3 together on July 21, 2025. From that date on, every request to one of those models returned an error. Retirement applied to the models themselves, so changing the prompt or retrying the call does not bring them back. Treat all three config entries as dead code paths and replace each model name with one that has not been retired.